**Q: I expected each streamed chunk from Claude to be a piece of text I could append. In the Anthropic Java SDK it's a `RawMessageStreamEvent`. How deep is the text buried?**

Three accessor hops deep. From the event, `event.contentBlockDelta()` leads to the content block delta event. From there, `deltaEvent.delta().text()` leads to the text delta. Finally, `textDelta.text()` gives the text to print.

For a synchronous stream, the chain looks like this:

```java
try (StreamResponse<RawMessageStreamEvent> streamResponse =
         client.messages().createStreaming(params)) {
    streamResponse.stream()
        .flatMap(event -> event.contentBlockDelta().stream())
        .flatMap(deltaEvent -> deltaEvent.delta().text().stream())
        .forEach(textDelta -> IO.print(textDelta.text()));
}
```

Note that `text()` appears twice with different roles. The first call, on `delta()`, selects the text delta, and the second, on `textDelta`, reads its contents. The variable `params` is your `MessageCreateParams`.